At month end, a finance manager named Oksana needs the billing area of her company's Claude organization. Today she asks an Owner to look things up for her, because nobody wants to make her an Owner just for invoices.

A custom role on a Claude Enterprise plan solves this. Besides product features, custom roles can grant admin permissions, which give members access to specific administrative areas like billing, identity or privacy without making them Owners. An Owner can create a role with the billing admin permission, assign it to Oksana's group, and set her member role to "Custom," since custom roles affect only such members.

For someone who needs everything on the administrative side, there is a broader option: the Owner access permission lets a custom role grant all of an Owner's admin permissions.